The Claude Console includes a guided setup flow for configuring workload identities, which are used by Workload Identity Federation (WIF) to authenticate workloads to the Claude Platform without static API keys. Each step of the flow is validated along the way. At the end, the flow supplies a test command that confirms the workload is able to authenticate.